**Glossary: five terms for working at the edges of the Anthropic Go SDK**

These entries cover vocabulary that comes up when Go code for the Claude API goes beyond the SDK's typed, documented interface.

**`ExtraFields`.** A map found at `message.JSON.ExtraFields` on a response struct, for instance the value that `client.Messages.New()` returns. Its type is `map[string]respjson.Field`. A property that arrives in the response without a matching struct definition is looked up here by name, and `Raw()` yields its JSON as a string: `message.JSON.ExtraFields["my_field"].Raw()`.

**sjson path.** The addressing syntax accepted by the first argument of the request option `option.WithJSONSet()`, taken from github.com/tidwall/sjson. Dots express nesting. `option.WithJSONSet("data.last_name", "Doe")` writes `"Doe"` to `last_name` within the request body's `data` object.

**SemVer.** Short for Semantic Versioning. The SDK generally follows the 2.0.0 conventions and treats backward compatibility as a serious commitment. "Generally" leaves room for certain breaking changes in minor versions, among them changes that the vast majority of users aren't expected to notice in practice.

**Technically public internals.** Parts of the library that Go code can reach but that are neither intended nor documented for external use. They form the other SemVer exception: a minor version may alter them incompatibly, so code built on them can break without a major upgrade.

**Issue tracker.** The place for feedback. Bugs, questions and suggestions are filed as issues in the `github.com/anthropics/anthropic-sdk-go` repository on GitHub. Reference documentation for the version 2 package is published separately, at `pkg.go.dev/github.com/anthropics/anthropic-sdk-go/v2`.